**Two conditions for a picture to reach Claude**

A recipe app wants Claude to look at a photo of a dish and read the cook's typed question about it. The Claude Messages API takes both in the same request, provided that the photo meets two conditions. Its format must be JPEG, PNG, GIF or WebP, written as the media types `image/jpeg`, `image/png`, `image/gif` and `image/webp`. It must also arrive by one of three delivery methods, called source types: `base64`, `url` or `file`. Reading images alongside text in this way is the capability named vision.